A platform team that wants to run the `earnings-reviewer` agent behind its own workflow engine, instead of having analysts install it as a Cowork plugin, creates it through `POST /v1/agents`. Both forms are built from one shared system prompt and set of skills, so the agent is the same on either surface. The cookbook for the Managed Agent route sits in Anthropic's `anthropics/financial-services` GitHub repository at `managed-agent-cookbooks/earnings-reviewer`.